A Claude user who wants Fitch Ratings credit research and data, CreditSights intelligence, and BMI country and sector risk analysis can find one marketplace plugin that covers all three. By its listing's account, that content arrives over one governed MCP (Model Context Protocol) connection. The plugin is called Fitch Solutions, and the Claude marketplace presents it with the line "Fitch credit intelligence, inside your AI workflow."